**What the decision-maker sees after a latency search**

Deciding between faster Claude API configurations takes one comparison of the current setup, both chosen results and the configurations tied with them. Each shows its latency in seconds at the chosen percentile, any second capped wait, quality, cost per task and full-pass count on the eval. Every kept change is listed beneath its result with the effect of removing it alone. A change never removed because the search stopped early shows its own measured ratio with a label saying so, and nothing more is billed just to fill the gap. A measured search calls this the hand-over.